**Q: Our org has customer-managed encryption keys enabled. If strict tool use is out for Claude Mythos 5.2, can we fall back to JSON outputs?**

No, both are unavailable. Structured outputs is the name that covers strict tool use (`strict: true`) and JSON outputs, and an organization with customer-managed encryption keys doesn't get structured outputs for Claude Fable 5.2 or Claude Mythos 5.2. In such an organization, leave `strict` out of your tool use and have your own code validate the tool input that the model returns. Organizations without customer-managed keys aren't subject to this restriction.